# Test-Driven Notes: Pinning Claude Sonnet 4.6 Limits in Python

A job scheduler has to know two things before it dispatches work to Claude: which model ID the target platform expects, and whether a long answer is possible. The plain Python below encodes both rules without any SDK.

```python
LONG_OUTPUT_BETA = "output-300k-2026-03-24"

LONG_OUTPUT_MODELS = {
    "Claude Sonnet 4.6", "Claude Sonnet 5", "Claude Sonnet 5.5",
    "Claude Opus 4.6", "Claude Opus 4.7", "Claude Opus 4.8",
    "Claude Opus 5", "Claude Opus 5.5", "Claude Haiku 5.5",
}

def allows_300k(model_name, is_batch, betas):
    return (is_batch
            and LONG_OUTPUT_BETA in betas
            and model_name in LONG_OUTPUT_MODELS)

def sonnet_46_id(platform):
    if platform == "Amazon Bedrock":
        return "global.anthropic.claude-sonnet-4-6"
    return "claude-sonnet-4-6"

assert allows_300k("Claude Sonnet 4.6", True, [LONG_OUTPUT_BETA])
assert not allows_300k("Claude Sonnet 4.6", False, [LONG_OUTPUT_BETA])
assert not allows_300k("Claude Sonnet 4.6", True, [])
assert sonnet_46_id("Claude Platform on AWS") == "claude-sonnet-4-6"
```

The first three assertions capture the output rule. Up to 300K output tokens requires three conditions together: the Message Batches API, the `output-300k-2026-03-24` beta header, and a supported model. On the synchronous Messages API, Claude Sonnet 4.6 tops out at 128K tokens.

The set holds display names and not model IDs. It contains nine models: three Sonnet versions, five Opus versions and Claude Haiku 5.5. Membership is checked by name, since Claude Sonnet 5.6 and Claude Opus 5.6 are not among the models named for this beta.

The last assertion guards against a tempting mix-up. Only Amazon Bedrock, where Claude Sonnet 4.6 is reached on the `bedrock-runtime` endpoint through the InvokeModel and Converse APIs, uses the prefixed ID. The Claude API, Microsoft Foundry, Claude Platform on AWS and Claude Models on Google Cloud (Google managed and Anthropic managed alike) all accept `claude-sonnet-4-6`.